**Setup failed once, so I ended up with two setup tokens while replacing our tunnel's CA. What do I do with them?**

Both get revoked in the end. In a Claude Enterprise MCP tunnel replacement of a setup-created certificate authority (CA), the setup token is the credential that an Owner creates so the setup component can run. Hold on to it until the tunnel passes a test with a tool call, even if setup has already succeeded.

After the test passes, an Owner revokes each token you obtained for this replacement under **Setup tokens** on the tunnel's page, skipping any that's already revoked. A Helm install has one more piece of cleanup: delete any `tunnel-setup` Secret, the Secret that held the token in the cluster.